Rumi is a coaching tool for teachers that its makers built with Claude "so every teacher can have a coach in their pocket." In a testimonial on the Claude for Nonprofits page, they say their agents turn a national curriculum into a year of daily lessons in a week, work that used to take expert teams years, and then coach teachers daily in their own language. They report that 95% of teachers rate the lesson plans as useful and that they support 16,000 teachers and 418,000 learners across 6 countries. Rumi is open source.